**Fork pull requests: default access to the MCP Registry token**

Pull requests from forks get no GitHub Actions secrets by default and cannot push branches to your repository. External contributors therefore cannot reach the token used to publish to the MCP Registry (currently in preview) unless the repository is misconfigured in one of two ways: publishing from a `pull_request_target` workflow that checks out PR-head code, or running the publish job on self-hosted runners in a public repository.